Suppose a user asks Claude to summarize a long text and then replies that the summary needs more focus on one topic. The second request resends the long text, includes Claude's summary and adds the new instruction. Claude has just analyzed that long text, yet it must tokenize it, embed it and add context once more unless the earlier work was saved. Prompt caching is the feature that removes this repetition from multi-turn conversations.